# Exercise: why did unrelated agents fail after web tools were enabled?

**Scenario.** An operator runs a self-hosted Claude Managed Agents server whose model requests go through a model gateway owned by another team. One agent needs to read current library documentation. The web tools, `web_search` and `web_fetch`, are off by default on a self-hosted server, so the operator adds this to the settings file and applies the change:

```yaml
web_tools:
  enabled: true
```

Afterward, every turn fails for all agents that use the default toolset, including agents that were never asked to search. What was skipped?

**Answer.** The YAML is correct, but two checks belong ahead of it. The first is whether the inference provider supports the web tools that are needed, since agents search and read pages through that provider. The second concerns the gateway, and it matches the symptom. A gateway has to pass both tool definitions along unchanged to a provider that runs them. When it rejects the definitions, agents with the default toolset fail on every turn.

**Correct order.**

1. Check the inference provider's support for the web tools.
2. Ask the gateway's owner to confirm that both definitions are forwarded unchanged.
3. Set `enabled: true` under `web_tools` in the settings file.
4. Apply the change.

**One more consequence to note.** Once the tools work, search queries and fetched URLs can carry session text to the provider's search service and to the sites that agents read.